**The `Monitor` tool in the Claude Agent SDK for Python**

`Monitor` is a tool in the Python Agent SDK that runs a background source and hands every event from it to Claude. Claude can then react to events without polling for them. The source is either `command`, a shell script, or `ws`, a WebSocket connection (Claude Code v2.1.195 or later). A call provides exactly one of the two.

```python
{
    "command": str | None,
    "ws": dict | None,
    "description": str,
    "timeout_ms": int | None,
}
```